A game-tools programmer has ported a big codebase and expects the first compile to produce a long wall of errors. She wants an orderly way to hand them out without someone reading the log and deciding what matters. The survey build prompt in Anthropic's Claude Code Migration Kit (`prompts/05-survey-build.md`) tells Claude to use a workflow and run one scripted survey build, meaning `[build command]` over everything, once.

Claude is then to parse the build's diagnostics into a machine queue: a TSV (tab-separated values file) of file, module, error code and message. The queue is sliced by `[module]`, her project's module granularity, and ordered leaves-to-root according to the dependency map. The prompt states the rule directly: "The error list is the queue; nobody re-derives it by judgment." The work list for her port is whatever the compiler reported.